A language tutoring app runs hour-long practice chats on Claude Opus 4.8. Partway through, the app switches the lesson from casual conversation to grammar correction. The developer wants to change Claude's instructions at that point without losing the prompt cache hits the long session has been getting.

Mid-conversation system messages, launched May 28, 2026, are made for this. On Claude Opus 4.8, the Messages API accepts a message with `role: "system"` inside the `messages` array, positioned after a user turn. Sending the new instruction this way preserves prompt cache hits when instructions change during a long-running session.

To use it, the developer adds a message whose `role` is `"system"` after the learner's turn and puts the grammar-correction instruction in it. Placement rules govern where such a message may appear, so the position has to satisfy them. No beta header is required.